**Q: A teammate archived an old vault during cleanup, and now our nightly scheduled deployment on self-hosted Claude Managed Agents shows as paused. Will it resume on its own?**

Someone has to unpause it. The scheduled deployment's creator needs to fix the error and then unpause the deployment.

The archived vault is a plausible trigger. A self-hosted Claude Managed Agents server pauses a scheduled deployment when something that the deployment uses, such as an environment or a vault, is archived or missing. A blocked MCP server host also causes a pause. Confirm which one applies by checking the scheduled deployment's runs for an error, and pass that error to the creator so that they can correct it before unpausing.